An organization whose legitimate life sciences research runs into Claude's biology safeguards has a route to expanded capabilities. The model in use matters. With Claude Sonnet 5.5, the High-risk Use add-on is the only way the program loosens biology safeguards, while with Claude Sonnet 5.6 the program eases the safeguards covering dual-use biology research. The route is an application to Anthropic's Life Sciences Verification Program, abbreviated LSVP, which gives access to safeguards designed for the full breadth of biology-related work.